The sector-overview skill from Anthropic's anthropics/financial-services repository includes an instruction that applies when the report is for a client. In that case Claude is to tailor the "so what", meaning the takeaway of the analysis, to the client's specific situation. The skill gives three examples of such situations: identifying merger and acquisition (M&A) targets, competitive positioning, and market entry.